**I've done OAuth with other platforms, so I'm guessing a Zoom app's permissions live in something like a scopes tab, separate from where I turn on webhooks. Is that how the Zoom Marketplace splits it?**

Yes. The Zoom plugin, a partner-built Claude plugin in Anthropic's knowledge-work-plugins repository, lists four app configuration sections in its reference for the Zoom App Marketplace:

| Section | Purpose |
|---|---|
| **App Credentials** | SDK Key/Secret, Client ID/Secret |
| **Scopes** | Configure OAuth permissions |
| **Feature** | Enable Meeting SDK, Video SDK, Webhooks |
| **Activation** | Make app installable |

OAuth permissions are set in Scopes, while Webhooks are enabled in Feature, alongside the Meeting SDK and Video SDK. Keys and secrets are found in App Credentials, and Activation is the section that makes the app installable.